Two shapes are valid for `fallback_credit_token`, the beta Claude Messages API parameter that passes a refusal's credit token to a retry on another model. They differ in what happens when the token fails. Shown as Python keyword arguments:

```python
# Default: a failed token returns a 400 error
fallback_credit_token=token

# A failed token still gets an answer, at the normal price
fallback_credit_token={"token": token, "mode": "best_effort"}
```

The first is the bare string. The second wraps the same token in an object. Either way, the refused request and the retry both need the `fallback-credit-2026-07-01` beta.